Where a piece of guidance belongs in Claude Code Projects (public beta) depends on what it describes. Something about the whole project, like a decision or a known pitfall, goes in project memory, the notes Claude stores as files. Something specific to a single repository, like how to build it, goes in a file that every cloud thread loads at startup when the repository is part of the project: that repository's `CLAUDE.md`.